Porting an event-listing call for Claude Managed Agents (beta) from one client to another means renaming its parameters. To fetch the newest idle event from the CLI, the flags are:

```text
--type session.status_idle --order desc --max-items 1
```

C# and Go capitalize the same three settings as `Types`, `Order`, and `Limit`. A curl request writes the filter as `types[]`. All of these forms map to the parameters named `types`, `order`, and `limit`.